Server-side fallback, which retries a refused request on another model, has beta status on Claude Platform and uses the header `server-side-fallback-2026-07-01`. Its platforms are the Claude API and Claude Models on Google Cloud (Anthropic managed), in beta on both. The supported models, by family:

- Fable: claude-fable-5, claude-fable-5-1, claude-fable-5-2
- Mythos: claude-mythos-5-1, claude-mythos-5-2
- Opus: claude-opus-5, claude-opus-5-5, claude-opus-5-6
- Sonnet: claude-sonnet-5-5, claude-sonnet-5-6